A one-off network hiccup and a real connectivity problem can look the same when piping the Claude Code install script into Bash ends in `curl: (23)` or `curl: (56)`. Telling them apart takes a connectivity check against the download server, `downloads.claude.ai`. A successful connection suggests the failure was intermittent, and retrying `curl -fsSL https://claude.ai/install.sh | bash` is the next step. Another option is a different installer; on macOS that is Homebrew, whose installs lack the native install's self-updating by default:

```bash
brew install --cask claude-code
```